**Q: Does an initiating-coverage report really put the investment case first and hold the company background until later?**

Yes. The layout in Task 5 (Report Assembly) of the initiating-coverage skill, part of the equity-research plugin in Anthropic's anthropics/financial-services repository, opens with the Investment Summary on page 1. Investment Thesis & Risks follows on pages 2-5.

Company background arrives after that, in a block called "Company 101" on pages 6-17, which covers topics such as the company's description, history, management and competitors. Financial Analysis then takes pages 18-30 and includes the historical analysis, the projection assumptions and the scenario analysis.